**A model change in Claude Code that a hook didn't approve**

A model switch in Claude Code can be requested by a command you type or by a client, such as an Agent SDK host or Remote Control. Either kind can be stopped by a hook that withholds approval, which leaves the session on the model it already had. The origin of the request changes the text. A client request gets `Model switch blocked by a PreModelSwitch hook`, with no target model in it, while a typed command gets `Model switch to <model> was blocked by a PreModelSwitch hook`. The hook involved in both cases is a PreModelSwitch hook.